The OpenID Connect (OIDC) provider for a Claude Tag Google Cloud identity connection is created inside the workload identity pool where Claude exchanges its identity token. Its issuer URL and subject mapping are set as follows:

```text
Issuer URL:         https://identity.anthropic.com/agents
Attribute mapping:  google.subject = assertion.sub
```

The mapping takes the token's subject, which names your organization and one agent (Claude's identity in a Slack channel), and makes it Google's subject. The provider also needs an attribute condition on `assertion.sub`; without one, other organizations' agents can authenticate to the pool.